Filing an issue, opening a pull request or joining a discussion in the Model Context Protocol (MCP) project is the work of a Contributor. Driving an SDK, a Working Group or another component belongs to Maintainers, and setting the direction of the whole project belongs to Core Maintainers. The final decision rests with the Lead Maintainers, known as BDFL, short for Benevolent Dictator for Life. These four levels form MCP's hierarchical technical governance, which resembles that of Python and PyTorch.